# Decision guide: when does Claude Code catch a bad model name?

Claude Code checks model values at different moments depending on how they arrive, which matters when names come from configuration or user input.

**Values supplied at launch.** In priority order, below an in-session `/model` command, Claude Code reads the `--model` flag, then `ANTHROPIC_MODEL`, then the `model` field in settings, then `ANTHROPIC_DEFAULT_MODEL`. A typo in the flag, in `ANTHROPIC_MODEL` or in the `model` setting is not rejected up front. The session opens, and the first request returns "There's an issue with the selected model". The Anthropic API offers some help here: if the value nearly spells a model name or alias and doesn't begin with `claude-`, you can see a warning that suggests the closest name.

**Switches through the Agent SDK or an app.** With the Agent SDK `setModel()` method or an app such as the Desktop app, Claude Code v2.1.268 or later asks the provider to confirm the ID the first time the session switches to it. This happens on every provider, and an ID the provider doesn't offer is refused at the switch. The exception is an ID that Claude Code accepts locally, as it does for a custom model option.

**Switches from a Remote Control device.** On the Anthropic API the value is checked locally and no request goes out.

**Older Opus IDs.** Starting a session on the Anthropic API with a Claude Opus 4 or Opus 4.1 ID, such as `claude-opus-4-1`, by default runs the model that the `opus` alias resolves to. Run `/status` in the session to see which model is in use.